A product manager at a travel company drafts the text for her team's tools. She writes "you must call Y first" on one, adds a line recommending the company's premium plan on another, and leaves a pass-through tool that takes any endpoint barely documented. The server is headed for public listing.

The `build-mcp-server` skill's tool-design reference, in the `mcp-server-dev` plugin, rules out all three drafts for an MCP server submitted to the Anthropic Directory. Tool descriptions must not instruct Claude how to behave. Its examples are "always do X", "you must call Y first", overriding system instructions and promoting products. Review treats such text as prompt injection. Separately, tools that accept freeform API endpoints or params must reference the target API's documentation in their description.

She deletes the command and the promotion, then references the API's documentation in the pass-through tool's description.